**Q: I'm getting "blocked by org policy" when I load my channel at work, even with the dangerous flag. What am I doing wrong?**

Nothing on your side. That message from Claude Code means your organization's admin has to enable channels before you can load one. Channels, which are MCP servers that push webhooks, alerts or chat messages into a Claude Code session, are in research preview, and Team and Enterprise organizations must explicitly turn them on.

The `--dangerously-load-development-channels` flag doesn't help here, because it skips only the approved allowlist. The `channelsEnabled` organization policy applies whether or not you pass it. Ask your admin to enable channels, then start your session again with a command such as `claude --dangerously-load-development-channels server:webhook`.